The `single-agent-loop` skill in Anthropic's single-agent-loop-kit repository has a naming rule for reruns. A variant is one version of the system scored on the eval. When a result is unclear, the chosen tasks are run again on both sides, the last kept variant and the new one, under new variant names that pair up, such as `baseline-rerun-v1` and `v1-rerun`. More reps of a task are not added to a variant that has already been compared. Filling in a task that only has a harness error is a different case, and that run goes in the variant it belongs to.